A new hire who accepts a job at Advantage Solutions still waits before working a first shift, and the company wants to close that gap, with Claude Code helping to redesign its communication with new hires. The stated benefit runs two ways: "The sooner someone's trained and on the floor, the better it is for them, and the better we show up for our clients." Those words belong to Bethany Miles, Advantage's Chief AI Officer.